After twenty minutes of reviewing admin pages, a nonprofit's program director wants to get back to drafting a grant proposal with Claude. She has visited so many pages that she ends up pressing the browser's back arrow over and over, or closing the tab and starting fresh.

The menu offers a direct exit. In the new Organization settings menu on Claude Team and Enterprise plans, "Back to app" is at the bottom of the menu, and selecting it returns a person to Claude. The director looks below the sections, at the foot of the menu, and selects "Back to app" to leave Organization settings. One condition applies: the option can be used only if it is shown, so she may not always find it there.